**Q: Setting up alerts on our EFS approval check. Which results mean a person needs to troubleshoot?**

Alert on three results when you retrieve a user profile marked for Enterprise Frontier Safeguards (EFS):

- **A status stuck at `pending`.** Anthropic usually decides within seconds. When `programs.efs.status` stays `pending`, the fix to follow is the one for a mark made under the zero data retention (ZDR) terms.
- **An empty `programs.efs`.** This is a customer with no status. The value is `null` in the API, `None` in Python and Rust, `nil` in Ruby and `Optional.empty()` in Java.
- **A feature that stays `inactive`.** Onboarding continues only when `storage` and `human_review_exemption` are `active`.

Each has its own fix. `rejected` is a different matter: it's a decision, and that customer is treated as one without EFS.